A chat interface built on the Claude Messages API can either show a summary of Claude's thinking or get the streamed answer on screen sooner, and neither option involves a beta header. For the faster start, empty out both reasoning blocks and progress update blocks so that the stream carries no thinking text:

```json
{
  "thinking": {"type": "adaptive", "display": "omitted"}
}
```

For summaries, set `display` to `"summarized"`, which fills both block kinds with summary text. The drawback there is that progress updates can't be told apart from reasoning.